Thinking tokens, which the Claude Messages API reports as `thinking_tokens` under `usage.output_tokens_details`, were measured at each effort level in Anthropic's example sweep. Effort sets how many tokens Claude spends on a response. Across three runs on Claude Opus 5.5, the ranges were 14–16 at `low`, 77–97 at `medium`, 19–116 at `high`, 234–275 at `xhigh` and 2,958–6,427 at `max`. The numbers depend on prompt and model.